The `supplier-quote-request` skill (Claude for Manufacturing plugin) keeps working when Microsoft 365 or memory is missing. Without the M365 document library, it asks for the drawing and specification as uploads. Without M365 mail, email drafts are handed back as always, since nothing is sent either way; bids are pasted or uploaded, and no reply is looked for. Without memory, the supplier response tracker is printed each run and not stored, and the skill says so and asks for it to be pasted back next time.